**Troubleshooting: missing pieces in Claude applications and their evaluations**

Each entry below uses material from the Claude Cookbook guide "Retrieval augmented generation" (published July 2, 2024), whose recorded evaluation used Claude 3 Haiku for generation and Claude 3.5 Sonnet as the judge model that grades answers against a reference.

**A long, detailed answer is graded incorrect.**
Look for a critical component that the answer omits. In the recorded run, one reference specified accuracy, cost and speed as the three key metrics. The generated text handled accuracy and speed, then listed F1 score, consistency, structure and bias/fairness. Cost appeared only in passing at the end, so Claude 3.5 Sonnet failed the answer. Extra material did not make up for the gap.

**A tool call contains a parameter value that the user never gave.**
Check which model made the call. For the models of July 2024, which the guide's evaluation names only as Opus and Sonnet, Sonnet was the likelier one to infer or assume a missing parameter, and Opus was the likelier one to ask for clarification.

**A contract analysis overlooks a serious legal risk.**
See whether the prompt gives Claude a role. A reference answer in the evaluation set says that a specific role context such as General Counsel, provided with XML tags, helps Claude find critical legal issues and risks that it might otherwise miss.

**A launch plan seems incomplete.**
Compare it with the rollout practices that another reference answer lists: monitoring and alerting, documentation and training, a gradual rollout, error handling and logging setup, load testing, thorough staging and testing, and retry logic for error handling.